A school timetable builder on `claude-opus-5-5` checks rooms and teacher availability through tools. Its developer sees a note such as "Lab 2 is taken on Monday, checking Lab 3 next" and files it under a hidden debug tab, taking it for internal deliberation.

That note is a progress update, and it belongs on the main screen. Claude writes these short notes between tool calls to say what it found and what it does next. The intended reader is the person watching the agent, here the school secretary, and the note is not reasoning. It arrives as its own thinking block, right before the tool call that it introduces, so the app can display it above the Lab 3 lookup.

The block is empty by default. To receive its text on the Messages API, set `thinking.display` to `"updates"` and send the `thinking-display-updates-2026-08-18` beta with each request, as the setting is in beta.